**Q: I have my prompt template and my list of test questions. Do I paste the whole list into one prompt and send it to Claude?**

No, each question becomes its own prompt. In step 3 of a prompt evaluation workflow, you take a question from the eval dataset (your sample inputs), merge it with the prompt template to form a complete prompt, and send that prompt to Claude for a response. Then you do the same for the remaining questions. Given this Python template:

```python
prompt = f"""
Please answer the user's question:

{question}
"""
```

the question "What's 2+2?" becomes:

```
Please answer the user's question:
What's 2+2?
```

A response might be "2 + 2 = 4". Three dataset questions yield three complete prompts and three responses, which go to grading next.